An application that wants to show a digest of Claude's reasoning from a Messages API stream gets no thinking text by default on Claude 4.7 and later models or on Claude Mythos Preview, where the thinking display setting starts at `"omitted"`. A different value puts a summary into the `thinking_delta` events. On some models that summary flows during thinking, and on others it appears once the reasoning has ended. The value that produces it is `"summarized"`.